Users of Fatima's bakery connector see the words "please sign in" in the chat when they ask Claude about their orders, but they get no button to click. Her MCP server uses lazy authentication, where only account tools require sign-in.

She can reproduce the problem by calling a protected tool without a token, here with the example name `get_my_orders`:

```bash
curl -si http://localhost:3000/mcp \
  -H 'Content-Type: application/json' \
  -H 'Accept: application/json, text/event-stream' \
  -d '{"jsonrpc":"2.0","id":2,"method":"tools/call","params":{"name":"get_my_orders","arguments":{}}}'
```

The correct answer is `401 Unauthorized` with a `WWW-Authenticate` header carrying `resource_metadata`, the URL from which Claude learns where sign-in happens. If she sees `200` with `isError: true` instead, the server is returning a tool error rather than failing the HTTP request. Claude passes such error text to the model as the tool result and shows no sign-in prompt. Fatima needs to send the `401` from her HTTP handler, before the MCP SDK runs.